A Claude Code session whose key comes from an `apiKeyHelper` script, or that uses Workload Identity Federation credentials, doesn't fetch its organization's centrally delivered configuration from Anthropic. The fetch needs network access to `api.anthropic.com` plus a directly configured API key, a token in `CLAUDE_CODE_OAUTH_TOKEN`, a Team or Enterprise OAuth login, or a `user_oauth` Anthropic profile. That last one counts from v2.1.257, unless its `base_url` points somewhere other than the Anthropic API. These are the delivery conditions for server-managed settings, a Claude for Teams and Claude for Enterprise feature.